`sandbox.socatPath` points the Claude Code sandbox network proxy at a `socat` binary installed outside `PATH`. It is a managed-only setting for Linux and WSL2 only, and it takes a string holding an absolute path. Claude Code drops a relative path and falls back to `PATH` lookup, the same way it finds `socat` when the key is unset. In `managed-settings.json`:

```json
{
  "sandbox": {
    "enabled": true,
    "socatPath": "/opt/admin/socat"
  }
}
```